**Q: Wouldn't it be dangerous for an MCP client to invoke tools on its own during sampling?**

It depends on whose tools are involved. SEP-1577 (Sampling With Tools, created 2025-09-30) discussed an out-of-scope follow-up in which the Model Context Protocol client calls only the tools of the server that made the sampling request, meaning the server that asked the client for a model completion. It described this variant as safe because it is limited to that server's tools, which the server would allowlist in the request.

The SEP noted a second benefit: propagating the mcp-session-id could keep any server-side session context and caching usable. That safety assessment covers only the same-server case. For calls to other MCP servers' tools, the SEP warned of high potential for privacy leaks or abuse.